A bicycle repair shop's chatbot has been live for a week, and its developer has an idea: leave the encrypted files that Anthropic writes to the shop's bucket in place for years, as a history of every customer question.

That plan doesn't work. Those files are Sealed Safety Data, which Enterprise Frontier Safeguards (EFS, in beta) writes to customer-owned storage. On Claude Platform and on Claude Models on Google Cloud (Anthropic managed), this data remains in the bucket for only a limited number of days after the request is sent. That span is the retention period, and it lasts at most 28 days, although with Amazon S3 on Claude Platform old versions and some objects stay longer. The team also can't read Sealed Safety Data, even in its own bucket. The readable copy of a prompt and response is a separate category called a Transcript.